Ingrid, a product designer, is sketching the empty state of a new assistant for hotel staff. New users stare at the blank text box and don't know what to ask. She wants to offer ready-made starting points and is looking for an existing pattern to show her engineers.

Claude's own interface has one. The workflow buttons below the chat input are examples of prompts, the user-controlled primitive of the Model Context Protocol (MCP). Each button is a predefined, optimized workflow that a user can start with a single click.

Ingrid can ask her engineers to define the hotel's common routines as prompts on their MCP server and attach each to a button. A click is one of the UI interactions that can trigger a prompt, along with menu selections and slash commands.